**Per-turn numbers to print while debugging lost thinking (Python)**

Two counts per turn show what preserved thinking is doing on a model like `claude-opus-5-6`: how many thinking blocks came back, and how many entries the Claude API reported. For each dropped block, you also want its location and cause.

```python
thinking_blocks = sum(block.type == "thinking" for block in response.content)
entries = response.input_transformations or []
print(f"thinking blocks: {thinking_blocks}, entries: {len(entries)}")
for entry in entries:
    if entry.type == "thinking_dropped":
        print(entry.path, entry.reason)
```

The `response` here has to come from the Python SDK's beta method, `client.beta.messages.create(...)`, called with `betas=["thinking-binding-controls-2026-08-01"]` and `thinking={"type": "adaptive", "block_binding": {"prefix_mismatch_behavior": "drop_block"}}`.